**A one-line docstring per tool should be plenty for a Python MCP server, shouldn't it? The code is pretty self-explanatory.**

The mcp-builder skill's quality checklist sets a higher bar than that. Anthropic's Python MCP guide requires all tools to have comprehensive docstrings that state their input and output types explicitly. When a tool returns a dict or JSON, its docstring must also include the complete schema structure of that return value, so a summary like "returns user info" would not pass. Docstrings carry weight in FastMCP, the MCP Python SDK's high-level framework, because it automatically generates a tool's description and `inputSchema` from function signatures and docstrings. Both docstring items sit in the checklist's Tool Configuration group.